Among the Claude API features that run the prefix check is token counting. The prefix check, part of preserved thinking on models such as `claude-opus-5-6` and `claude-sonnet-5-6`, verifies that the content ahead of a thinking block still matches what was there when Claude produced the block. If your code changed that earlier content, a count request can fail with HTTP 400 and a message like this:

```text
messages.1.content.0: Invalid `signature` in `thinking` block. The block is bound to a different conversation. Remove the block, or set `thinking.block_binding.prefix_mismatch_behavior` to "drop_block".
```

Here "a different conversation" refers to different content before the block; sessions and users are not compared.